**We track a lot of assets and a long text list gets hard to read. Is there any visual view for the ip-legal deadline report?**

There is a dashboard offer. The portfolio skill in the ip-legal plugin of Anthropic's claude-for-legal repository tells Claude to offer a dashboard when a report from `/ip-legal:portfolio --report` lists more than about 10 assets, or any time the user asks for one.

The offer is shaped for portfolio data and has three parts. One is a count by registration status: live, in grace, lapsed and pending. Another is a deadline timeline. The third is a sortable portfolio table showing jurisdiction, type and next-action date.